When a task run through a Claude plugin keeps reaching context limits from handling too much in a single pass, dividing the work can help. The same applies to a workflow that draws on several tools simultaneously. In both situations, the component to consider adding to the plugin is sub-agents, specialized helpers that allow Claude to spread the job over separate context windows.